For sensitive work, or for code you don't know well, you may want Claude Code's permission prompts to come to you so that you approve or reject them personally. No sandbox, container, or other isolation is needed for that. Launch the session with `claude --permission-mode default`, which selects Manual mode. The flag takes `default` because that is the config value for Manual mode.